**Q: Can my Claude Opus 4.1 tool declarations stay as they are if I only swap the model ID to `claude-fable-5-2`?**

No. Migrating from Claude Opus 4.1 or earlier to Claude Fable 5.2 means moving to the latest versions of the text editor, code execution and computer use tools. The text editor has two extra requirements: name it `str_replace_based_edit_tool`, and remove any code that uses its `undo_edit` command. For computer use, Claude Fable 5.2 returns a 400 error for `computer_20251124` everywhere except Amazon Bedrock. On the other platforms, declare `computer_toolset_20260801` and update your agent loop for the toolset.